**Q: I copied the IDs over to the Config page and I'm fairly sure they're right, yet the Microsoft 365 connector in Claude Desktop throws AADSTS700016 at sign-in. What else could it be?**

Check the **Azure cloud** setting as well as the IDs. In Claude for Government, `AADSTS700016` means the **Client ID** or **Tenant ID** on the Config page doesn't match any application in the selected **Azure cloud**. Compare both IDs with the application's Overview page in Microsoft Entra, then confirm that **Azure cloud** names the cloud where you registered the application. Microsoft 365 GCC uses the commercial Entra service, so it stays on **Commercial**. GCC High and DoD tenants use the Azure Government cloud and need the matching **Azure cloud** value instead.